Jonas administers tools for a software firm in Munich whose PagerDuty account lives on the EU service region. He is filling in the form to let Claude read incidents and is about to accept every default value as shown.

One default needs changing. In the Claude Tag PagerDuty connect form, the "Allowed websites" field comes preset to `api.pagerduty.com`. PagerDuty accounts on the EU service region use a different host, so Jonas should enter:

```text
api.eu.pagerduty.com
```

What decides this is the service region of the PagerDuty account. Accounts outside the EU service region keep the preset `api.pagerduty.com`. The other field, "Claude's API key", takes the key from PagerDuty as usual, and Jonas clicks **Connect** to save the connector.